**Claude Science in a HIPAA organization**

Claude Science is not HIPAA eligible and isn't covered under the Business Associate Agreement (BAA). That exclusion includes code Claude runs on members' computers and on machines they connect to over SSH, so protected health information (PHI) must be kept out of it. An Owner of a HIPAA organization can still let members run code in two places: a virtual machine on their Mac or Windows PC, and a server or cluster over SSH. Remote control can't be used in these organizations.